**Q: Which model ID goes in an SDK example? Is Bedrock any different?**

A: The rules that the Claude SDKs share, found in the anthropic-sdk-rust CLAUDE.md, say that examples use a current model ID or the generated constant for one. Bedrock examples do have a further requirement: they use an inference-profile model ID. Such an ID carries a prefix, either `global.` or a regional one such as `us.`. An example written for the Bedrock client should therefore name its model with one of those prefixes.